**SigV4 signing is sorted. What other headers go on the external key creation call for Claude Platform on AWS?**

Apart from the AWS credentials (including `x-amz-security-token`), the curl form of Create External Key on Claude Platform on AWS sends three headers. One names the workspace, one declares the JSON body, and one sets the API version:

```bash
-H "anthropic-workspace-id: $ANTHROPIC_AWS_WORKSPACE_ID" \
-H 'Content-Type: application/json' \
-H 'anthropic-version: 2026-10-21'
```

The one to remember when porting a script is `anthropic-workspace-id`, since the equivalent call to `api.anthropic.com` doesn't include it. The request is a POST to `https://aws-external-anthropic.$AWS_REGION.api.aws/v1/organizations/external_keys`, and the key config it creates is scoped to your organization, with workspaces attaching to it.